**Get Plugin Usage (Claude API)**

Get Plugin Usage is an organization analytics endpoint of the Claude API. It reports install and invocation usage per plugin for a given day, in paginated results sorted by plugin name. Three surfaces are covered: Claude Code, Cowork, and Chat and Cowork unified, which means Cowork's features inside claude.ai chat. The API key used for the call must have the `read:analytics` scope.

```
GET /v1/organizations/analytics/plugins?date=2026-03-02
```